# Annotated script: labeling live chat messages with `claude-haiku-5-5`

This Python SDK script tags a chat message as positive or negative, and measures the prompt first.

```python
import anthropic

client = anthropic.Anthropic()

system = "You label customer chat messages."
messages = [{"role": "user",
             "content": "Classify this as positive or negative: The parcel came early!"}]

# (1)
count_response = client.messages.count_tokens(
    model="claude-haiku-5-5", messages=messages, system=system
)
print(count_response.input_tokens)

# (2)
response = client.messages.create(
    model="claude-haiku-5-5",          # (3)
    max_tokens=1024,
    output_config={"effort": "low"},   # (4)
    system=system,
    messages=messages,
)
```

**(1)** Token counting looks at a request that has not been made yet. It receives the same `model`, `messages` and `system` as the planned call, and the returned object reports the input size in `input_tokens`. That number lets the script judge cost ahead of time.

**(2)** The real request follows, with `max_tokens` set to 1024.

**(3)** A two-way label in a live chat is both simple and speed-critical, the one kind of job for which `claude-haiku-5-5` is recommended. Its rates are $0.10 for input and $0.50 for output per 1M tokens. `claude-sonnet-5-6` charges twenty times as much ($2.00 / $10.00) and `claude-opus-5-6` forty times as much ($4.00 / $20.00). The gap is no reason to make `claude-haiku-5-5` the application's general model: tasks that are not simple and speed-critical belong on one of the others.

**(4)** The effort setting is nested. It is the `effort` key of the `output_config` dictionary, set to `"low"` for this classification.